**`forceLoginOrgUUID` and the keyless Console sign-in**

`forceLoginOrgUUID` is a Claude Code setting that, when deployed in managed settings, stops Claude Code from offering the keyless sign-in, the Claude Console route that creates no API key. An administrator sets it to the Console organization ID and delivers it to each developer's machine with device management tooling. Roles have to be in order beforehand: every developer needs a role that can create API keys. After deployment, anyone who lacks such a role cannot sign in to Console at `/login`.